The "Outside counsel review recommended" warning is shown by the written-consent skill in Anthropic's claude-for-legal repository when an action falls in its review-flag category of major one-off matters, such as a merger or new financing round. Claude is told to display it before drafting. The message names the action type, calls it a major corporate action where a precedent-adapted draft may not be sufficient, suggests having outside counsel review before circulation, and ends by asking, "Want me to proceed with a draft anyway?"